**Choosing by goal: code location, MCP reachability, or both**

Match the Claude Managed Agents (beta) feature to what you want to control. For the agent's code to run on infrastructure you operate, use a self-hosted sandbox. For Anthropic to reach an MCP server inside your network, use an MCP tunnel. Wanting execution as well as tool access inside your boundary is the case for running the two independent features, self-hosted sandboxes and MCP tunnels, together.